`guide` is the default value of `pedagogy_posture`, the supervisor's setting that the legal-clinic `client-letter` skill (Anthropic's anthropics/claude-for-legal repository) reads to decide who drafts a letter. In this mode Claude is told to produce the structure and a checklist covering required elements, plain-language targets and the sign-off per the student practice rule. Claude asks the student to draft each section, then gives feedback on register, reading level, required elements and what the student missed. It offers to fill a section only once the student has tried once.